**Keeping skills and plugins in Claude but out of the Claude Code sync**

An admin on a Team or Enterprise plan may want members to keep their skills and plugins in Claude without syncing them to Claude Code. Disabling Cowork will not do it, because the Claude Code sync is unaffected by that switch. Disabling Skills for the organization goes further than wanted: Skills is then off for the organization, the sync ends, and anything already synced disappears from Claude Code. To stop only the sync, use Claude Code managed settings and give both `syncClaudeAiSkills` and `syncClaudeAiPlugins` the value `false`.